The `thinking-binding-controls-2026-08-01` beta header, sent to the Claude Messages API without a `thinking.block_binding` field, leaves enforcement of preserved thinking as it was and does not alter what the model receives. On a request that gets no error, the API records the check, which tests each `thinking` block against the conversation before it, and lists every failing block as a `thinking_mismatch_allowed` entry in `input_transformations`. That makes the header alone a zero-risk detector for history edits in production.